**Token economy of stronger Claude models**

Token economy here refers to a stronger Claude model's tendency to spend fewer tokens on a given task. It explains why the cheapest configuration is frequently a more capable model at a lower effort setting, winning on both cost and score. The effect is a measured direction and has no fixed magnitude. It was observed at list prices on ordinary-sized tasks and varies by benchmark, so an app's own eval has to confirm it before anyone relies on it.